A luggage brand trained its own message sorter two years ago, in English, on suitcases. Since then it has added a repair program, renamed half its warranty categories and opened shops in Japan and Italy. Each change means relabeling old tickets, and each country seems to demand another model or a translation step.

Both pressures are reasons to classify support tickets with Claude through the Claude API instead of traditional machine learning (ML). An established ML approach is laborious and data-intensive to change, whereas Claude adapts to new classes or revised class definitions without extensive relabeling of training data. Traditional ML also typically needs separate models or extensive translation processes for every supported language, while Claude classifies tickets in various languages without either. The developer adds "repair program" to the category list, rewrites the warranty definitions and sends Japanese and Italian tickets to the same classifier.